**Harness design for `"between_tools"` thinking**

`"between_tools"` thinking on Claude Sonnet 5.5 (the type that replaces `"disabled"`) leaves history management to the harness, because `drop_block`, which discards thinking blocks after an edit, is not available there. Two designs work. An append-only harness adds new turns at the end and never alters earlier ones. An editing harness strips the `thinking` blocks starting at the edited turn and continuing through every later turn. For example, after rewriting turn three of six, it removes the thinking blocks from turns three through six before sending the request.